**Correction log: three errors in our AWS refusal coverage sheet**

Our team keeps a spreadsheet of which Claude models are listed for Messages API classifier refusals, the HTTP 200 responses with `stop_reason` of `refusal` that come back when a safety check declines a request. An audit turned up three mistakes.

**Error 1: one "Bedrock" column.** Amazon Bedrock and Amazon Bedrock (bedrock-runtime) had been merged, although their lists differ. Amazon Bedrock has eight entries: Claude Fable 5.1, Claude Fable 5, Claude Mythos 5.1, Claude Mythos 5, Claude Opus 5.5, Claude Opus 5, Claude Sonnet 5.5 and Claude Haiku 5.5. Nothing numbered 5.2 or 5.6 belongs there.

**Error 2: bedrock-runtime treated as a superset.** It comes close, carrying every model on the Claude API's Messages API list but one. The exception is Claude Mythos 5, which Amazon Bedrock does list. Claude Models on Google Cloud and Microsoft Foundry (hosted on Anthropic) list Claude Mythos 5 as well, while Claude Platform on AWS and Microsoft Foundry (hosted on Azure) do not.

**Error 3: Claude Sonnet 5.6 ticked everywhere.** One tick was wrong. Amazon Bedrock is the lone platform without it. Ticks stay for bedrock-runtime, Claude Platform on AWS, Claude Models on Google Cloud and both Microsoft Foundry hostings.

We added a totals row as a checksum:

| Platform | Models listed |
| --- | --- |
| Claude Models on Google Cloud | 12 |
| Microsoft Foundry (hosted on Anthropic) | 12 |
| Amazon Bedrock (bedrock-runtime) | 11 |
| Claude Platform on AWS | 9 |
| Amazon Bedrock | 8 |
| Microsoft Foundry (hosted on Azure) | 5 |